**Risk as the sorting rule for speed changes**

Turning on caching, cutting a prompt and switching models can all make a Claude API application faster, yet they endanger different things. Caching leaves what the model can do untouched. Cutting a prompt alters what the model sees. Switching models trades dollars, capability or answers for time. Those differences define three kinds of lever: request and display settings, loop and output changes, and tradeoffs. Absent any other priority, work through them in that sequence, and run the eval (the workload's quality test) on a change of any kind.